A developer reviewing how an agent builds its multiple-choice prompts wants a checklist for a well-formed one. The QuickDesign skill, in the anthropics/claude-plugins-community repository, specifies the shape of each question sent through the `AskUserQuestion` tool, which shows the user a clickable picker:

- one short header of at most 12 characters, such as `Model`, `Style` or `Approve`
- one clear question sentence
- 2-4 options, each with a `description` that names the tradeoff in cost, quality, time or capability
- `multiSelect: false` for picker gates, and `true` only when "select all that apply" actually makes sense, such as enabling features

One item stays off the list. The UI automatically adds an "Other" option for free-text input, so the skill says never to include it manually.